**A grant that is on hold or not in effect**

An Anthropic-issued grant in Claude Enterprise can be on hold, or can fail to be in effect for a role. The first response is to open the Grants page in Organization settings and resolve whichever requirements are unmet. When no requirement needs fixing, the matter goes to the organization's Anthropic account team. Two labels identify this state: the Grants page shows "Action required," or the role shows "Grant withheld."